A developer at a language school, Amara, is building a practice chat for Spanish learners. Her first draft glues everything into one long string with "Student:" and "Tutor:" labels, and she suspects there is a proper way to say who said what.

The Claude API has one. The `messages` parameter of `messages.create` is a list of objects, structured like a conversation with Claude. Each object has a `role`, which is either `user` or `assistant`, and a `content`. The student's lines take the `user` role and Claude's lines take the `assistant` role. With the Anthropic TypeScript SDK:

```typescript
import Anthropic from "@anthropic-ai/sdk";

const client = new Anthropic();

const response = await client.messages.create({
  model: "claude-sonnet-5",
  max_tokens: 2048,
  messages: [
    { role: "user", content: "How do I say 'good morning'?" },
    { role: "assistant", content: "Buenos días." },
    { role: "user", content: "And 'good night'?" },
  ],
});
```